# Six Tool Categories Compared: Queries in the cowork-plugin-customizer Skill

The cowork-plugin-customizer skill, part of the cowork-plugin-management plugin in Anthropic's knowledge-work-plugins repository, has a reference file, `search-strategies.md`, that suggests how to find out which tools an organization uses. All six categories begin with a search for product names. Three of them add a second search built from working vocabulary, and three do not.

| Category | Product-name search | Second search | Evidence to look for |
|---|---|---|---|
| Source control | "GitHub" OR "GitLab" OR "Bitbucket" | "pull request" OR "merge request" | Repository links, CI/CD mentions |
| Project management | "Asana" OR "Jira" OR "Linear" OR "Monday" | "sprint" AND "tickets" | Task links, project board mentions |
| Analytics | "Datadog" OR "Grafana" OR "Mixpanel" | "monitoring" OR "observability" | Dashboard links, alert configurations |
| Chat | "Slack" OR "Teams" OR "Discord" | No second search | Channel mentions, integration discussions |
| Design | "Figma" OR "Sketch" OR "Adobe XD" | No second search | Design file links, handoff discussions |
| CRM | "Salesforce" OR "HubSpot" | No second search | Deal mentions, customer record links |

Project management has the longest list of candidate products, at four, and CRM has the shortest, at two. The remaining categories name three each.

The operators differ in one place. Nearly every suggested query joins its terms with OR, while the second project management query, "sprint" AND "tickets", uses AND.

Links recur as evidence: repository, task, dashboard, design file and customer record links each appear. Chat is the one category whose evidence includes no links, since it relies on channel mentions and integration discussions.